**Claude Fable 5.1 compared with Claude Fable 5 on narration**

Claude Fable 5.1 by default writes fewer user-facing updates than Claude Fable 5 during long tool-calling turns, meaning turns in which the model chains many tool calls. Two factors widen the difference: a higher effort level and a longer tool chain. What users notice is an agent that says nothing for minutes at a time, or a final message that reports on the last step only and leaves out the rest of the task.